A high school debate coach wants background material for her students, and she cares that it shows more than one side and admits what is not known. Before trusting an automated helper, she reads the `/research` slash command in the research-agent demo of Anthropic's claude-agent-sdk-demos GitHub repository.

The command ends with a list called Quality Standards, which sets four expectations for Claude's research:

```
- Minimum 3 sources per subtopic
- Include diverse perspectives
- Flag areas where information is uncertain or conflicting
- Note knowledge gaps for potential follow-up
```

A subtopic is one of the angles that a topic is split into at the start, and each should rest on at least 3 sources. The second item speaks to her wish for several sides. The last two ask Claude to mark shaky or contradictory areas and to record gaps that someone might pursue later.